**Q: Our studio is going through AI Fluency for Creative Work together and I'm leading the chat on the 4D lesson. Is there a reflection prompt we could discuss?**

There is one. The lesson reflection for "The 4D Framework" in Claude Academy's AI Fluency for Creative Work course asks each learner to consider a collaboration of their own and decide which loop runs more deliberately and which mostly runs on instinct. The two loops in question are the framework's Two Nested Loops. The inner loop, Description and Discernment, is describing what you want, evaluating what comes back, and refining. The outer loop, Delegation and Diligence, covers what gets handed over, what stays yours, and the responsibilities you carry once the work goes out.